Priya is debugging a self-hosted sandbox setup for a logistics company. She sends a test request to see whether jobs are waiting, and the answer comes back instantly every time the queue is empty. She would like the call to linger briefly in case something shows up.

The Claude API's beta Poll for Work endpoint is non-blocking by default: with no wait specified, it returns at once when no work is available. The optional `block_ms` query parameter sets how long to wait for work before returning, and its value must fall between 1 and 999 milliseconds.

```bash
curl "https://api.anthropic.com/v1/environments/$ENVIRONMENT_ID/work/poll?block_ms=900" \
    -H 'anthropic-version: 2026-10-21' \
    -H 'anthropic-beta: managed-agents-2026-04-01' \
    -H "Authorization: Bearer $ANTHROPIC_API_KEY"
```

A full second, 1000, is out of range. In normal operation the pre-built environment worker in the SDKs and CLI makes this call for her.